`claude_file_uploaded` and `claude_file_deleted` are the Activity Feed types to check when the Claude Compliance API returns 404 for a `claude_file_...` ID. Recent records of these types help reconcile the ID. They do not cover every deletion: a file that was deleted along with its chat gets no `claude_file_deleted` activity. For that reason, look for the chat's `claude_chat_deleted` activity too. All three strings are valid values for the feed's `activity_types[]` filter.